**Got a 529 on a Claude Opus 5.6 request with a JSON output schema. Earlier it was a 429. Should I rewrite the schema?**

Retry first. When you use structured outputs with Claude Opus 5.6, the API compiles the JSON output schema, and it can return a 429 or a 529 error while doing so. Treat both status codes as retryable in your client.

Keep them separate from the 400 error that most nonstandard schema keywords cause on Claude Opus 5.6. That one calls for editing the schema by removing the keywords. Teams moving from Claude Opus 5.5 or earlier Opus models, or from Claude Sonnet 5.5 or 5, should confirm that their retry logic covers 429 and 529.